**`CLAUDE_CODE_EXIT_AFTER_STOP_DELAY`**

`CLAUDE_CODE_EXIT_AFTER_STOP_DELAY` is a Claude Code environment variable that automatically exits SDK mode after a specified idle duration. It was added in version 2.0.35, and Anthropic's changelog describes it as useful for automated workflows and scripts. The same release migrated `ignorePatterns` from project config to deny permissions in the localSettings.